Letting a creator concentrate on the idea rather than the plumbing is the goal Anthropic gave on July 25, 2025 for its app-building feature in the Claude app. Anthropic says prompt engineering, error handling, and orchestration logic are among the technical details Claude handles. The feature in question is Claude-powered artifacts, artifacts that interact with Claude through an API to work as AI-powered apps.